**Q: My terminal shows lines like `[journal] cache hit for` followed by some hex. What is the Claude orchestration mode example telling me?**

It is saying that a subagent was skipped because its result was already on file. In this Python example for the Claude API, `journaled(prompt, compute)` stores results under a hash of the prompt:

```python
key = hashlib.sha256(prompt.encode()).hexdigest()
cached = _load_journal().get(key)
if cached is not None:
    print(f"[journal] cache hit for {key[:12]}", file=sys.stderr)
    return cached
result = compute()
```

The hex is the first 12 characters of that SHA-256 key, printed to stderr. On a hit the stored result is returned and `compute()`, which would run the subagent, is never called. Matching is on exact prompt text, so a reworded subtask produces a different key and runs again.